# Does the plugin actually make answers better?

Lucía's legal-drafting plugin loads fine: its skills appear and the connector connects. Her manager asks whether Claude's drafts are any better with it, and all she has is a few side-by-side impressions.

Seeing a Claude plugin load proves only that its parts are present. Measuring quality is the job of plugin evals in Claude Code. Lucía writes eval cases for her plugin and runs:

```
claude plugin eval
```

The command grades the results and compares them against a run without the plugin. That comparison tells her whether the plugin's skills improve Claude's output, which gives her manager a measured answer rather than an anecdote. It is a separate step from `claude plugin validate`, which checks that the manifest and component files parse.